After a trade show ends, a kitchen-appliance maker's Python script takes people off the booth team one at a time and leaves an empty shell behind in Claude Enterprise. Dozens of these shells have piled up.

One Admin API call disposes of the group itself. With an Enterprise Admin API key carrying `write:rbac_groups`, the Python SDK method below sends `DELETE /v1/organizations/rbac_groups/{rbac_group_id}`:

```python
client = anthropic.Anthropic()

deleted_group = client.beta.organization.rbac_groups.delete(
    "rbac_group_01UvWxYzAbCdEfGhIjKlMn"
)
```

The response confirms which group is gone:

```json
{
  "id": "rbac_group_01UvWxYzAbCdEfGhIjKlMn",
  "type": "rbac_group_deleted"
}
```

People in the group stay in their organizations. They lose the permissions of the group's attached roles, and any group spend limit stops covering them. A group provisioned by the company's identity provider (`source_type: "scim"`) is not deleted; the call returns 400.